Five method names appear at the "call methods" step for Contact Center web campaigns, and that step is reached once `zoomCampaignSdk:ready` has fired. The names are `open` and `close`, `show` and `hide`, and `endChat`. They belong to the Web Campaign SDK, as documented in "Web Lifecycle and Event Model", the Contact Center web reference included in the partner-built Zoom plugin for Claude.